**Worked Example: Testing a ProjectHub Skill**

Drawing on early experience, Anthropic's guide to building skills for Claude lists three areas that effective testing typically covers: triggering tests, functional tests and performance comparison. The examples below are the guide's own; the first two use a sample skill for ProjectHub.

**Triggering.** These tests confirm that the skill loads when it should. It ought to fire on obvious tasks and on paraphrased requests, and stay inactive on unrelated topics.

```
Should trigger:
- "Help me set up a new ProjectHub workspace"
- "I need to create a project in ProjectHub"
- "Initialize a ProjectHub project for Q4 planning"

Should NOT trigger:
- "What's the weather in San Francisco?"
- "Help me write Python code"
- "Create a spreadsheet" (unless ProjectHub skill handles sheets)
```

**Function.** The next question is whether outputs are correct. Functional tests check for valid outputs, successful API calls, working error handling and covered edge cases. The sample follows a Given/When/Then layout:

```
Test: Create project with 5 tasks
Given: Project name "Q4 Planning", 5 task descriptions
When: Skill executes workflow
Then:
  - Project created in ProjectHub
  - 5 tasks created with correct properties
  - All tasks linked to project
  - No API errors
```

**Performance.** The last area sets out to prove that the skill beats a baseline in which no skill is used, measured with the metrics from the guide's Define Success Criteria step. In the guide's illustration of what a comparison might look like, the run without the skill needs instructions from the user each time, 15 back-and-forth messages, 3 failed API calls requiring retry and 12,000 tokens. With the skill, the workflow executes automatically, with only 2 clarifying questions, 0 failed API calls and 6,000 tokens.